# Design note: error handling in a Claude Tag Bundle editor

**Scope.** Our internal tool edits Claude Tag Bundles. A Bundle, returned by the Claude API as a `BetaClaudeTagBundle` object, is a named collection of connectors, Plugins, repositories, credentials, and domains available to Claude in a Slack channel or Slack workspace. The tool calls one beta endpoint, Update Bundle, at `POST /v1/organizations/claude_tag/bundles/{bundle_id}`. That endpoint alters a Bundle's name, description, or instructions, so the form has three fields.

**Decision.** The handler branches on `error.details.error_code` in the response body rather than on the HTTP status, because most of the endpoint's ten codes share a status with others.

| `error.details.error_code` | HTTP status |
|---|---|
| `bundle_attachment_not_supported` | 400 |
| `bundle_on_call` | 400 |
| `cmek_not_ruled_out` | 400 |
| `cmek_operation_unsupported` | 400 |
| `api_key_scope_missing` | 403 |
| `claude_tag_writes_not_enabled` | 403 |
| `compliance_configuration_restricted` | 403 |
| `organization_level_scoped_api_key_required` | 403 |
| `remote_sessions_not_enabled` | 403 |
| `slack_channel_set_up_settings_conflict` | 409 |

**Fallback.** The general HTTP errors of the Claude API can occur on this method too. The handler therefore has a default branch that shows the status and response body when none of the ten codes is present.

**Bundles managed in claude.ai.** Updating one of these returns 400 even when the submitted text is valid. The tool's message for a 400 mentions this possibility, so that the editor does not assume the name or instructions were malformed.

**Display.** Each failure message shows the exact code beside the Bundle's identifier.